**Our agent has a long tool loop, and I'd like the beta tool runner to stop re-uploading the conversation each turn. Do I have to build message threads into it by hand?**

You may already have them. The beta tool runner uses a message thread by default when two things are true: your SDK release ships the thread helper, and your platform supports threads. The minimum releases are Python `anthropic` 2.2.0, TypeScript `@anthropic-ai/sdk` 1.2.0, Go v2.2.0, Java 3.2.0, C# `Anthropic` 13.2.0, PHP 1.2.0 and Ruby 2.2.0.

A message thread (beta, Claude's Messages API) stores the conversation on the server briefly, so later requests send only new messages. It brings one constraint: `system` and `tools` can't change between turns on that thread.